A finding in `tfcompat`, the breaking-change tool of anthropics/terraform-provider-anthropic, is a generated workspace that shows one of two problems when the provider built from checkout NEW is compared with the one built from checkout OLD. In the first, NEW's outcome ranks worse on this scale, listed from worst to best:

```
error > replace > update > no-op
```

In the second, the two plans differ in a value that was known in OLD's plan.